`BetaAcademyEnrollmentStatus` is the status type for Academy Enrollments, the beta Claude API records of a member's progress in a Claude Academy course. It is one of four variants:

- `BetaAcademyEnrollmentEnrolledStatus` (enrolled)
- `BetaAcademyEnrollmentInProgressStatus` (in progress)
- `BetaAcademyEnrollmentCompletedStatus` (completed)
- `BetaAcademyEnrollmentWithdrawnStatus` (withdrawn)

The API reference defines the type as a choice among these four names.